**Q: A database URI can be passed as an environment variable in a cloud sandbox just as in the MongoDB cookbook's self-hosted one, can't it?**

No, the two differ. The README for the self-hosted sandbox of the MongoDB Atlas cookbook for Claude Managed Agents says that `MONGO_URI`, the connection string, is the user's secret and not Anthropic's. Since the user builds and runs that container, the URI is an ordinary environment variable that never reaches the control plane or the session event history. A cloud sandbox, according to the same README, has no env-var or vault channel for a database secret. There the credential stays on the host side, behind a custom tool.